**Leftover volumes from Claude Managed Agents sandboxes on GKE**

A volume can outlive its sandbox on a GKE cluster where the `v1alpha1` Agent Sandbox API is gone. If the sandbox was deleted before its owned objects were repointed at `v1beta1`, the volume stays until someone deletes it by hand. Find such volumes by comparing two listings:

```sh
kubectl -n cma get pvc
kubectl -n cma get sandboxes
```

To keep later deletions from leaving volumes behind, follow the recovery reinstall of the Claude Managed Agents `cma-sandboxes` chart with the owner reference patch:

```sh
for object in $(kubectl -n cma get pvc,secrets,pods,services -o jsonpath='{range .items[?(@.metadata.ownerReferences[0].apiVersion=="agents.x-k8s.io/v1alpha1")]}{.kind}/{.metadata.name} {end}'); do
  kubectl -n cma patch "$object" --type=json -p '[{"op":"replace","path":"/metadata/ownerReferences/0/apiVersion","value":"agents.x-k8s.io/v1beta1"}]'
done
```